"Hand over the values" is the Owner's final step when creating an MCP tunnel and its tokens in Claude Enterprise. The Owner gives the engineer the tunnel ID and the domain. The tokens travel differently: the connect token, plus the setup token if one was created, are sent through the organization's secrets manager. The engineer is the person who deploys the tunnel stack.